# Briefing for a team that takes over Safety Case review

Your organization is moving a workspace to Enterprise Frontier Safeguards (EFS, in beta) with its own Google Cloud Storage bucket. This briefing covers what that means for reviewers.

**The work is yours.** Anthropic Human Review is always off under EFS, which leaves Safety Cases to your own team.

**You can read the material.** Transcripts and Safety Cases aren't sealed. They go to the bucket chosen under **Safety Case and Transcript storage** in the Claude Console, which the Admin API calls `transcripts_storage`. It may be the very bucket chosen under **Sealed Safety Data storage** (`safeguards_storage`).

**How review gets switched off depends on the tool.** Ask whoever assigned the bucket which route they took:

- In the Claude Console, saving the workspace turns Anthropic Human Review off, and this can take up to 2 hours.
- Through the Admin API, attaching the bucket isn't enough. The request has to set `human_review` to type `disabled` too. That same setting resolves the error `human_review_on_with_external_storage`. A different error, `approval_required`, means that Anthropic has to approve turning review off first.

**One field shows the result.** Open the Workspaces page, then the workspace's side panel, and look at **Case review by**. A Console save worked if it reads **My organization**. Any other value calls for a second attempt: open the workspace on the Data retention page and click **Save** again, even though nothing has changed. Should that be impossible, or should the field still read something else, contact your Anthropic account team and keep real traffic away from the workspace until you have.